**Official and experimental MCP extensions**

Official extensions and experimental extensions are the two kinds that SEP-2133 (created 2025-01-21) defined for the Model Context Protocol (MCP). Official extensions are maintained by MCP maintainers. Experimental extensions are maintained within the MCP organization as an incubation pathway, where Working Groups and Interest Groups prototype and collaborate on extension ideas, but they are not yet officially accepted. SEP-2133 is a Final proposal kept for the historical record; the current MCP specification is authoritative.